A developer is moving a market-research workflow from direct Messages API calls to Managed Agents. His old code set `thinking` to `{"type": "adaptive"}` for models that answered without reasoning unless asked, and he wonders what he has to do so that the agent still reasons through hard steps.

Nothing has to be switched on. In Managed Agents, adaptive thinking is always on: Claude determines for each request whether to think and for how long. That suits agent work, where the need for reasoning changes from step to step.

The Messages API differs. There, adaptive thinking is on by default, has to be requested on models where it is off by default, and can be turned off with `thinking: {"type": "disabled"}` on models that accept that value.